Daily versus quarterly is the contrast AngelList draws when it describes how fresh its fund data is. Its Claude marketplace listing says the financials are refreshed every day instead of once a quarter, so investment decisions can rest on current numbers. The claim is AngelList's own, and it concerns AngelList MCP, the Model Context Protocol product behind the AngelList plugin for Claude.